A wedding-planning assistant keeps each couple's preferences in a memory store. The app deletes a chat's session as soon as the window closes, and the flower choice made in the last minute is gone next time.

On self-hosted Claude Managed Agents, memory changes that the session's sandbox hadn't saved can't be recovered. This order gives it time to save before a deletion:

1. Point the client at your own server. In cURL samples, swap `https://api.anthropic.com` for `$ANTHROPIC_BASE_URL`, or your credential goes to Anthropic.
2. Wait until the session isn't `running`, because the server can refuse to archive it otherwise.
3. Copy any needed `/workspace` files, since archiving removes the volume.
4. Archive the session.
5. Let 2 minutes pass, then delete the session.

Every session that uses a memory store should be deleted this way.